The Message Batches API supports output of up to 300k tokens on certain Claude models when this beta header is used:

```
output-300k-2026-03-24
```

The supported models are Claude Opus 5.5, Claude Opus 5, Claude Sonnet 5.5, Claude Sonnet 5, Claude Haiku 5.5, Claude Opus 4.8, Claude Opus 4.7, Claude Opus 4.6 and Claude Sonnet 4.6. Claude Fable 5 does not appear among them. Its stated max output is 128K tokens, the synchronous Messages API limit.